**The value `"skill_version_deleted"` in Claude API responses**

The string `"skill_version_deleted"` marks a Claude API response as describing a deleted Skill Version. It appears in the successful response to `DELETE /v1/skills/{skill_id}/versions/{version}`, the Delete Skill Version endpoint, and it is the same whichever skill or version was deleted:

```json
{"id": "id", "skill_version_id": "skill_version_id", "type": "skill_version_deleted"}
```

The response is a `DeletedSkillVersion` object, and the field that holds this constant string is `type`.